Ando uses scheduled deployments in Claude Managed Agents, which run an agent on a cron schedule, to keep hiring and sales teams moving. Its agents autonomously watch channels for proposed next steps, follow up when those steps are due, and send meeting reminders.